An infrastructure engineer owns AWS KMS and a Claude Console admin owns the workspaces, and together they want a workspace on Claude Platform on AWS encrypted under their own key. The engineer builds the key in the KMS console or from the AWS CLI, then sends over the key's ARN. The admin signs in to the Claude Console through AWS, adds the key and attaches it, knowing that the attachment can't be reversed. This handoff is the shape of the setup for CMEK, short for customer-managed encryption keys.